**First-pass analysis in the IP Legal plugin**

IP Legal is a plugin for intellectual property (IP) practice, listed in the Claude marketplace at claude.com/marketplace/plugins/ip-legal. According to its listing, it runs first-pass trademark clearance and freedom-to-operate triage, screens invention disclosures for initial patentability, checks open source compliance, reviews IP clauses, and tracks registrations and renewal deadlines. It also drafts and triages cease-and-desist letters and DMCA takedowns, on both the sending and the responding side.

Three of its skills perform an early analysis, and the listing sets an explicit limit on what each one delivers.

The `clearance` skill handles trademarks. It pairs a knockout check with a similar-marks check and is used when a new mark is proposed or when someone asks whether a mark is available. Its output is a flag list, which the listing distinguishes from a clearance opinion.

Patents that might stand in the way of a product fall to `fto-triage`, where FTO abbreviates freedom to operate. The skill takes a structured first look at potentially blocking patents while a product, process or feature is under evaluation. That first look is not an FTO opinion.

The widest in subject matter is `infringement-triage`, which spans trademark, copyright, patent and trade secret. One use is assessing whether someone is infringing the user's IP. It returns a flag list with the factors that cut each way, and the result is not a finding.